**Troubleshooting: artifacts look missing or duplicated in a Compliance API chat export**

*Applies to:* Claude Enterprise organizations reading claude.ai chats with the Compliance API's Get chat messages endpoint. An artifact is a versioned document, for example code or Markdown, that the assistant generated or updated in a response. A message lists these in its `artifacts` array, where each entry has `id`, `version_id`, `title` and `artifact_type`.

**The same artifact `id` shows up on several messages.**
This is expected. Claude can revise an artifact over multiple assistant turns within a chat. The `id` stays constant while every revision receives a fresh `version_id`. An export that deduplicates on `id` alone would drop revisions, so record the `version_id` too.

**The exporter sends the artifact's `id` to the content endpoint.**
Change it to send `version_id`, such as `claude_artifact_version_01KmNpQrSt3UvWxYz5AbCdEfG`. Passing `id` is correct for `files` and `generated_files` entries, each to the content endpoint for its own array, but artifacts are fetched by version.

**Claude created an artifact in the chat, yet no message lists it.**
It may be a code artifact, identified by the `cart_` prefix. Messages never include code artifacts in `artifacts`. The List code artifacts endpoint does return them, although its results do not say which chat produced each one.

**A Research report has no artifact entry.**
Reports from Claude's Research feature can be left out of `artifacts`. In that case the report text is part of the message's `content`, so make sure the export stores the content blocks.